# Worked example: branching a conversation from an earlier message (Python Agent SDK)

A developer has a long Claude Code session about an authentication module. Partway through, the conversation committed to one design, and the developer now wants to explore OAuth from the point before that choice without losing the existing history.

The Python Agent SDK provides `fork_session()` for this. It is synchronous, and it copies a session's transcript into a new session while the original stays as it was:

```python
def fork_session(
    session_id: str,
    directory: str | None = None,
    up_to_message_id: str | None = None,
    title: str | None = None,
) -> ForkSessionResult
```

The developer picks a branch point from `get_session_messages()`, whose results each carry a `uuid`. This script assumes the session holds at least four messages and branches at the fourth:

```python
from claude_agent_sdk import (
    ClaudeAgentOptions,
    fork_session,
    get_session_messages,
    list_sessions,
)

sessions = list_sessions(directory="/path/to/project", limit=1)
if sessions:
    original_id = sessions[0].session_id
    messages = get_session_messages(original_id)
    forked = fork_session(
        original_id,
        up_to_message_id=messages[3].uuid,
        title="Try the OAuth approach",
    )
    options = ClaudeAgentOptions(resume=forked.session_id)
```

The copy runs up to and includes the message named by `up_to_message_id`. Without that argument, the fork would receive the entire transcript. The call passes no `directory`, so all project directories are searched for the session.

Supplying `title` names the fork. Had it been omitted, the SDK would have derived a title from the original session and added `(fork)` after it.

The returned `ForkSessionResult` holds the new session's UUID in `session_id`, and passing that value as `resume` in `ClaudeAgentOptions` continues the branch. One thing stays behind: the original session's file checkpoints are not part of the fork, so the new session cannot be rewound to a checkpoint captured before it was forked.